A marketing firm has finished a seasonal campaign that used Claude to draft ad copy. It wants the campaign's project shut down, but the year-end report still needs that project's history. The account manager has been leaving it active out of fear of losing the records.

Archiving the Claude Platform workspace meets both needs. It deactivates the workspace and keeps its historical data for reporting. In the Claude Console, open the workspace's **More actions** menu (three dots) and select **Archive workspace**.

The record of credentials survives as well. The Admin API, which manages workspaces programmatically, still lists the workspace's keys, marked as archived. Archiving can't be undone, so the firm should be sure the campaign is over. The default workspace cannot be archived at all.